Server tools, the MCP connector and the advisor tool carry over in server-side fallback, the Claude API beta that retries a refused request on another model. The fallback model can call all three. Images from MCP tools are the exception: they are left out after the fallback model takes over, and no error is raised. The `fallbacks` field covers one request only, so model calls made by your own tools don't receive it.